`tool_use_id` and `result` are the fields that a `user.tool_confirmation` event fills in for Claude Managed Agents (beta). The first carries the ID of the paused tool-use event, and the second is `"allow"` or `"deny"`. In TypeScript:

```typescript
await client.beta.sessions.events.send(session.id, {
  events: [{
    type: "user.tool_confirmation",
    tool_use_id: event.id,
    result: (await approve(event)) ? "allow" : "deny",
  }],
});
```

The SDK does not supply `approve()`. The developer writes it to ask a person or apply a rule. It should return a denial for unattended runs and must never wave through every paused call.